Port 7844, on TCP as well as UDP, must be reachable outbound toward `198.41.192.0/19` and `2606:4700:a0::/44`, which are the address ranges of the tunnel edge. Outbound access to `api.anthropic.com:443` is needed too, while no inbound port gets opened. These are the network conditions for a host running an Anthropic MCP tunnel, and the `/create-docker-mcp-tunnel` command in the mcp-tunnels plugin has Claude confirm them during its preflight step.